Samuel, a backend developer at a logistics firm, clicks **Refresh** in the MCP Inspector hoping to see every background job on his server. Only the ones his client already knew about are updated. His logs also show no separate request for a finished job's output.

Both observations match modern-era tasks, on the 2026-07-28 revision of MCP. The Inspector polls `tasks/get` only. There is no `tasks/list` in this era, so **Refresh** in the Tasks tab re-polls the task handles that the client already holds. A completed task also inlines its result: the full task object shows `resultType: complete`, and no blocking `tasks/result` call is made. Samuel reads the output from the completed task itself. The `tasks/list` and `tasks/result` calls he expected are part of the legacy era, before 2026-07-28.